`client.beta().files().upload(...)` is the call in the Anthropic Java SDK that sends a local file to the Claude API so a Managed Agents session can use it. It takes a `FileUploadParams` object from `com.anthropic.models.beta.files`, whose builder accepts a `java.nio.file.Path` through `.file(...)`. The call returns a file object, and its `id()` is the value to keep, because mounting the file in a session later refers to it by that ID.

```java
import com.anthropic.models.beta.files.FileUploadParams;
import java.nio.file.Path;

var file = client.beta().files().upload(FileUploadParams.builder()
    .file(Path.of("data.csv"))
    .build());
System.out.println("File ID: " + file.id());
```